Spellbook, a legal AI company that builds contract tools on Claude, runs its Claude-powered review agents across about 530,000 contracts every month, according to Anthropic's Spellbook case study. Chat is counted separately from those reviews: the same case study says Spellbook handles more than 700,000 chat messages each month, and that the people sending them are practicing lawyers.